Craft.io is a product management platform with a listing in the Claude marketplace at claude.com/marketplace/plugins/craft-io. The integration connects Claude directly to a user's Craft.io data so that the whole product lifecycle can be managed from Claude. The listing names five parts of that lifecycle: the backlog, PRDs (product requirements documents), customer feedback, roadmaps and strategic OKRs (objectives and key results).